**Is there a quick way to prove that our approved-hosts list for Claude Desktop is actually blocking anything?**

Yes, try a host that shouldn't be allowed. The `sshHostAllowlist` key in Claude Code's managed settings limits Claude Desktop's SSH sessions to hostnames matching the patterns you list. For a non-empty list, restart Desktop on a computer where you deployed it, add an SSH connection whose hostname is absent from the list (`other.example.com` works as a test value), and select **Test connection**. An applied allowlist produces this message:

```text
Connection failed: Blocked by policy
```

An empty list, `[]`, is checked differently: **Add SSH connection** is gone from the environment selector in the **Code** tab.